No confirmation prompt ever appeared while a property appraiser's agent ran commands on a folder of comparable-sales files, and the developer wonders whether the approval screen is broken.

Nothing is broken. In the Claude Managed Agents API (beta), the agent toolset, `agent_toolset_20260401`, defaults to the `always_allow` permission policy, under which calls run without a check. Custom tools, the ones your application runs itself, share that default. The toolset's `default_config` is optional, so this Python entry enables it with `always_allow`:

```python
tools=[{"type": "agent_toolset_20260401"}]
```

To get prompts, add a `default_config` whose `permission_policy` is `{"type": "always_ask"}`, which makes each call wait for approval.

The same short entry behaves differently on Amazon Bedrock: an agent toolset sent with no policy gets `auto`, where the server allows, denies, or asks, or `always_ask` where `auto` isn't available.